Developers who call Claude Haiku 4.5 through the API weren't touched when the model left the model selector on October 29, 2026. That removal was about the menu that Free, Pro, and Max users see in chat, Claude Cowork, and Claude Design. For API use, Haiku 4.5 is still available on Claude Platform.